**Calls made while the client was offline**

Your process restarts, opens a new stream, and reads only the events that come next. In a Claude Managed Agents (beta) session with async tools, that leaves a hole, because the agent may have issued tool calls during the outage and a call keeps waiting until it has a result. The client has to go back over the events it missed and answer those calls. Handling that backlog belongs in the client's reconnect logic.